Following up on signature requests, known as envelopes, falls to five tools in the Claude marketplace plugin RIA Sign: `get_envelope`, `list_envelopes`, `cancel_envelope`, `send_reminder` and `download_signed_pdf`. Contract templates are managed with `save_template`, `edit_template`, `get_template` and `list_templates`. The account side of this WhatsApp signing plugin is served by `list_contacts`, `get_usage` and `upgrade_plan`.